**Design note: bringing Claude Code to an engineering group**

*Purpose.* This note records what an engineering lead established while planning to introduce Claude Code, Anthropic's coding tool, to a group of developers.

*Plan.* The company is comparing Claude's Team plan with its Enterprise plan. Either one can be used with Claude Code, so basic access to the tool does not settle the comparison. The Claude Help Center treats the two together in an article called "Use Claude Code with your Team or Enterprise plan."

*Credentials.* Where a developer works with an API key, the credential that identifies a caller to an API, Claude Code allows the key to be managed through environment variables. An environment variable is a named value held in the environment in which a program runs. The onboarding checklist gets an entry for this topic.

*Review.* Code Review is a feature that can be set up for Claude Code. Because it involves setup, the rollout plan lists it as its own task and assigns one engineer to own it.

*Measurement.* Management has asked how the group will learn about its use of the tool. Claude Code has usage analytics, and the lead intends to look there first.

*Open item.* Before choosing between Team and Enterprise, the lead will confirm the availability of Code Review and usage analytics on each plan, a question that this note does not answer.